An analytics engineer at a food delivery company loads two tables for a Claude Enterprise organization: connectors from `GET /v1/organizations/connectors`, and decisions on connector requests from the Activity Feed, the Compliance API's record of events. Joining each decision's `mcp_server_id` to a connector's `id` doesn't line the rows up.

The two fields identify different things. In an `admin_connector_request_resolved` activity, `mcp_server_id` points to the directory connector that the request was for. It is not the `id` of one of the organization's connectors. For a decision made in claude.ai, it can also be an older identifier.

The engineer should drop the join on connector `id`, store the field as a directory connector reference, and keep rows that don't match anything. The connector data comes from the Admin API's Connectors API, which is in beta, needs `anthropic-beta: ce-connectors-2026-09-16`, and isn't available with HIPAA readiness enabled.